An SEO site-audit agent summarizes its crawl history halfway through a job. The developer tells Claude the reduced token allowance on that one request, then goes back to her default settings, and later steps are paced as though the earlier spend never happened.

Her agent uses a task budget, the Claude API beta feature (header `task-budgets-2026-03-13`, models including `claude-opus-5-6`) that gives Claude a token countdown for an agentic loop. After client-side compaction, the server has no record of the removed spend, and `remaining` defaults to `total` whenever it is omitted. The computed value must go on every request afterward, including the one that compacts.

With 45,000 tokens removed from a 128,000-token budget, she reuses this Python dictionary until the history is replaced again:

```python
output_config = {
    "effort": "high",
    "task_budget": {
        "type": "tokens",
        "total": 128000,
        "remaining": 128000 - 45000,
    },
}
```